**New to tool search here. I looped over my tools, set `defer_loading: true` on all of them to save context, and now I get a 400. What did I break?**

Your loop deferred the tool search tool as well. The Claude API returns a 400 `invalid_request_error` when every tool is deferred, with this message: "At least one tool must have defer_loading=false. All tools cannot be deferred."

A deferred tool loads only after Claude discovers it through search, and the search tool itself must never carry that flag. Remove `defer_loading` from its entry so that it looks like this regex-variant definition:

```json
{
  "type": "tool_search_tool_regex_20251119",
  "name": "tool_search_tool_regex"
}
```

It also helps to leave your 3–5 most frequently used tools non-deferred, so Claude can call them without searching first.